**Q: I've used other Zoom Rooms scopes like `zoom_rooms:delete:room:admin`, so I went looking for a delete scope for Digital Signage and found nothing. Am I missing it?**

There is none listed. Under Zoom Rooms Content in the granular scopes reference of the Zoom plugin for Claude, the Digital Signage library endpoints use just two actions, `read` and `write`. Adding, updating and deleting all fall under a `write` scope, and no Digital Signage scope with an `update` or `delete` action appears in that table. For instance, "Delete Digital Signage library playlist" maps to `zoom_rooms:write:digital_signage_library_playlists:admin` (or `:master`), and "Update a Digital Signage image or video file" maps to `zoom_rooms:write:digital_signage_library_contents:admin` (or `:master`).